The tool description for code execution on the Claude API instructs Claude to share files by copying them into `$OUTPUT_DIR`, the directory captured after each Bash command. The `content` list of captured files isn't sent to Claude, however. If your application depends on getting a file, prompt Claude to copy it and list the directory within one command:

```bash
python /tmp/make_report.py && cp /tmp/report.pdf "$OUTPUT_DIR/" && ls "$OUTPUT_DIR"
```

The `ls` output then confirms the capture.